Which recurring workflows should become skills, and which rules belong in the code repository, are questions that Claude Enterprise addresses in a single consolidated list of recommendations. To get a finding to someone who is able to act on it, the finding can be shared with that person as an artifact. One such list comes with every smart report, the team-level report on work in Claude that Anthropic announced as generally available in October 2026.